**Reading a citation format back to its document type**

A citation returned by the Claude API reveals, through its location format, what kind of document it refers to. A page location means that Claude cited a PDF. A char location means that the cited material was a plain text document. A content block location means that the citation came from a custom content document. These three pairings cover every document type that the citations feature supports, since the format of a citation follows from the type of document it was drawn from.